Gainsight (CS), the Claude marketplace listing that connects Claude to Gainsight CS, says it powers autonomous, multi-step workflows. The listing gives four areas for these workflows: risk escalation, renewal playbooks, QBR prep and expansion plays. Automation of this kind is the third part of the listing's tagline, after querying data and writing back to Gainsight.